A research coordinator has two hundred lung clinic notes and a request from her supervisor: pull out the breathing test results, the diagnosis and the test date from each one. She wonders how much specification she has to prepare before any extraction can start.

With the clinical-note-extract skill, found in the healthcare plugin of Anthropic's GitHub repository anthropics/healthcare, the answer is very little. The skill performs structured extraction from clinical notes. Its Step 1 turns the user's request into a precise schema object, a list of the variables to extract, which Step 2 then executes against. The schema is small by design, and most fields need only a description. A field for the test date can be this short:

```json
"test_date": { "desc": "date the PFTs were performed", "check": {"kind": "date"} }
```

Even there, `check` is optional. Only `desc` is required.